Two teams at Mei's company sign in to Claude Desktop through the same Claude apps gateway. After she restricted providers in `managed-settings.json`, the data team's Cowork and Code tab sessions carried on, while the support team's did not match the list.

The difference lies in their gateway policies. With `allowedProviders` set, Cowork and Code tab sessions already count as `"gateway"` for users whose policy delivers settings under the `code` key. For other users, Mei adds `"customEndpoint"` to the list and pins the gateway's URL as `ANTHROPIC_BASE_URL` in the `env` block:

```json
{
  "forceLoginMethod": "gateway",
  "forceLoginGatewayUrl": "https://claude-gateway.internal.example.com",
  "parentSettingsBehavior": "merge",
  "allowedProviders": ["gateway", "customEndpoint"],
  "env": {
    "ANTHROPIC_BASE_URL": "https://claude-gateway.internal.example.com"
  }
}
```

`"allowedProviders": ["gateway"]` requires Claude Code v2.1.285 or later, and the key stays off the gateway host.